**Memo to a team running Claude Fable 5.1: what Claude Fable 5.2 changes**

Anthropic compared the two Fable versions on coding and on research, and the results point in opposite directions.

*Coding.* The comparison covers 463 of the 478 problems in Anthropic's SWE-bench Pro subset, those whose reference solutions also pass without network access. Scores on this subset are not comparable to the public leaderboard. Fable 5.1 at its default effort solved 92.4% for $1.17 USD per solved task. Fable 5.2 at `high` raised that to 96.3% and cost $1.39 USD. At `low` effort, Fable 5.2 solved 94.6% for $0.39 USD, beating Fable 5.1's default result at about a third of the cost.

*Research.* On the 44 DeepResearch Bench II tasks scored for every model, Fable 5.2 was 20% to 61% cheaper than Fable 5.1 at each effort level, but it scored 4.7 to 7.0 points lower. At default effort on the Messages API, it cost 4.3 times as much as Claude Sonnet 5.5 with no measurable gain. It cost 2.9 times as much as Claude Opus 5.5 and scored 1.9 points below it.

*Where Fable 5.2 fits.* Use it for demanding reasoning and long-horizon agentic work, or when your evals of the newest Claude Opus model at higher effort still fall short. Most agent workloads should instead begin with the newest Opus model at its default effort.

*Before any trial.* Fable 5.2 has data retention requirements, so check them first. Then measure both versions and the newest Opus model on the team's own tasks, because a higher price did not buy a higher score on the research benchmark.